Building a new Claude plugin happens in a conversation: the user describes what the plugin should do, Claude builds it, and the finished result appears as a file card. Choosing Save plugin is the step that puts it in the account. To open this conversation, with the request prefilled, a user on a paid plan (Pro, Max, Ultra, Team or Enterprise) goes to Customize, then Plugins, then Add, and picks Create with Claude.